While writing a parser for activity records, a developer at a podcast network adds a branch for consent events that have no organization attached. No such record has turned up in testing, and she wonders whether widening the date range would surface one.

It would not. The Activity Feed in Claude Platform's Compliance API (`GET /v1/compliance/activities`) has two consent activity types, `user_consent_recorded` and `user_consent_revoked`. The feed returns them only when they have an `organization_id`, the field naming the organization where an activity occurred. This holds regardless of when the activity was recorded, so an older `created_at` window does not return consent activities that lack the field's value.

Her parser can group consent activities by `organization_id` directly. It still needs to handle `null` for other types, because events not tied to an organization, such as account-level sign-outs, carry a `null` value there.